**Charts from tabular data with @claude**

Turning a table of data into a polished chart is a task that @claude (Claude Tag) has a dedicated plugin for. The chart can be produced as a PNG, as an SVG or as interactive HTML that is self-contained. In place of curl scripts, this plugin comes with a charting kit written in Python. Its name is claude-tag-data-viz, and it belongs to Anthropic's claude-tag-plugins repository on GitHub.